# Questions and answers: Claude Sonnet 5 and Claude Sonnet 5.5

**How are the two models related?**
Claude Sonnet 5 is an earlier Sonnet with near-Opus quality on coding and agentic work. Claude Sonnet 5.5 succeeded it and is now the previous Sonnet, still served on the Claude API. Claude Sonnet 5.5 keeps the tokenizer, the 1M context window, the 128K output limit and the $2 / $10 price per million input/output tokens. Its cache reads cost $0.10 per million tokens.

**What does Claude Sonnet 5 do when `thinking` is omitted?**
It runs adaptive thinking. Manual budgets through `budget_tokens` are removed, and `effort` takes `low`, `medium`, `high`, `xhigh` or `max`.

**Can Claude Sonnet 5 take sampling parameters?**
Non-default values are rejected. On API version `2026-10-21`, any value is rejected, so leave them out.

**Will effort settings behave the same on Claude Sonnet 5.5?**
The levels are recalibrated, so test them again. Claude Sonnet 5.5 defaults to effort `high` with adaptive thinking on.

**How is thinking turned off on Claude Sonnet 5.5?**
Sending `thinking: {type: "disabled"}` produces a 400. Use this field, with effort no higher than `high`:

```json
"thinking": {"type": "between_tools"}
```

**What else breaks in the upgrade to Claude Sonnet 5.5?**
There are five breaking changes in total, and four remain after the thinking change:

- A forced `tool_choice` returns a 400.
- Thinking blocks are tied to the model and the conversation.
- Computer use needs `computer_toolset_20260801` on the Claude API and Google Cloud.
- The advisor tool refuses Claude Opus 4.8, Claude Opus 4.7 and Claude Sonnet 5 as advisors.